**What comes in the PaidSync.ai Google Ads and Meta Ads Skills plugin?**

The Claude marketplace listing for Google Ads and Meta Ads Skills by PaidSync.ai shows the Paidsync connector, which connects to mcp.paidsync.ai, and these skills: ad-budget-pacing, ad-copy-writer, ad-waste-finder, ads-drop-diagnosis, ads-results-recap and agency-weekly-check. In that order, they project month-end spend against a budget, review and write ad copy, rank wasted ad money in dollars, explain why results dropped or cost per result rose, write results recaps for a period, and triage every client account for an agency or anyone running many ad accounts.